The Oracle AI Data Platform Workbench Engineer Agent is Oracle's Claude Code plugin for Oracle AI Data Platform (AIDP) Workbench, and it handles a range of data engineering work. It ingests files. It profiles data and sets quality rules. Pipelines can be both authored and repaired by it, and it provisions clusters. For debugging, the plugin works via the Spark UI.